After a new "explain this chart" feature shipped in an astronomy-club app, its developer opened AWS Cost Explorer to see what was behind the added spend. The app uses Claude Platform on AWS, and the view showed only a lump total.

That is what Cost Explorer offers for this platform: spend aggregated as Claude Consumption Units (CCUs), the $0.01 USD unit in which AWS Marketplace bills the usage. It tells you how many units were metered overall.

The detail is in the Claude Console, which gives a real-time cost breakdown for Claude Platform on AWS. You reach it through the AWS Console. The developer can keep Cost Explorer for the overall CCU figure and open the Claude Console when the question is what that figure consists of right now.